`description` and `instructions` are two optional text fields on a `sandbox_path` resource, which names a folder or file already in the sandbox of a Claude Managed Agents session on Amazon Bedrock (beta). `description` says what the path holds and takes up to 1024 characters. `instructions` says how the agent should use the path and takes up to 4096 characters. The model receives both as context.

```json
{
  "type": "sandbox_path",
  "path": "/opt/templates",
  "description": "Report templates",
  "instructions": "Start each report from one of these templates."
}
```